Return the session in the response body rather than in a cookie when your back end finishes a sign-in that an app started on a device. To do its part (code exchange, ID token validation, account creation or linking), the server needs the redirect URI, `nonce`, code verifier, and code from the app. Earlier, that app put its authorization values in the URL, because it lacks the client assertion required for a pushed authorization request. This arrangement is the confidential client route in Sign in with Claude, a beta service.